The Haiku subagents in the Claude Cookbook's decomposed claims agent (cost optimization guide, August 9, 2026) are small workers that each run their own tool loop on one well-scoped task. Every subagent receives only the tools its task needs. Two of the five task-and-tool pairs look like this in Python:

```python
(
    "Report coverage in force, policy status, inception date, exclusion codes, and excluded drivers.",
    {"get_policy"},
),
(
    "Report the repair estimate total and the payout after deductible.",
    {"lookup_repair_estimate", "calculate_payout"},
),
```

These tool names belong to the example's insurance application, and each subagent's report becomes one of the findings passed to the final decider.